**Simplest way to put an ordinary sentence into an MCP prompt message?**

Use text content. Under the Model Context Protocol (MCP) specification version 2026-07-28, text content represents a plain text message. It is an object whose `type` is `text` and whose `text` field holds the words:

```json
{
  "type": "text",
  "text": "The text content of the message"
}
```

Place this object in the `content` field of the prompt message, next to a `role` of "user" or "assistant". Of the five content types that MCP prompt messages allow, text is the most common one for natural language interactions. The others are image, audio, resource link and embedded resource.